A startup founder runs agent sessions from a Java service. She has written her own counter to keep each session within a budget, and a script that copies skills out of a GitHub repository. She wonders whether her SDK version already supports either job.

Version 2.53.0 (2026-08-07) of the Anthropic Java SDK added support for session budgets and for skills auto-loading from GitHub, which correspond to her counter and her script. The same release added support for the advisor tool and for pinned inference location.

Two more items on her list arrived later. Version 2.57.0 (2026-08-19) added Managed Agents web search config and self-hosted sandbox memory. She needs 2.53.0 for the first four features and 2.57.0 or later to have all six.